**Picking a Claude Code metric for a question**

Eight kinds of measurement are available from Claude Code over OpenTelemetry, and all include the standard attributes. Spending in USD comes from `claude_code.cost.usage`, token consumption in tokens from `claude_code.token.usage`, and active time in seconds (`s`) from `claude_code.active_time.total`. The other five are unitless counts. Sessions started are in `claude_code.session.count`, lines modified in `claude_code.lines_of_code.count`, pull requests created in `claude_code.pull_request.count`, git commits in `claude_code.commit.count`, and code editing tool permission decisions in `claude_code.code_edit_tool.decision`.